Up to 24 hours since last use is how long Claude Platform caches a JSON schema sent to shape Claude's response. That schema is the only thing cached: the prompt and Claude's output are not stored. These terms belong to structured outputs, whose zero data retention (ZDR) eligibility is listed as qualified, with restrictions that apply to Covered Models.